# Permission matrix for CMEK tasks on Claude Platform on AWS

Setting up a customer-managed encryption key (CMEK) means creating an AWS KMS key in the AWS account that hosts your organization, adding it, and attaching it to a workspace. The table maps each task to what it requires.

| Task | Required |
| --- | --- |
| Create the key and set its policy | `kms:CreateKey` and `kms:PutKeyPolicy` in the hosting AWS account |
| Do the setup in the Claude Console | The **Admin** role |
| Sign in | `aws-external-anthropic:AssumeConsole` |
| Add a key | `aws-external-anthropic:RegisterKey` |
| View keys | `aws-external-anthropic:ListKeys` and `aws-external-anthropic:GetKey` |
| Attach a key, workspace side | `aws-external-anthropic:UpdateWorkspace` or `aws-external-anthropic:CreateWorkspace` |
| Attach a key, key side | `kms:DescribeKey`, `kms:Encrypt` and `kms:Decrypt` on the key |
| Pick the key from a list (optional) | `kms:ListKeys` and `kms:DescribeKey` |

The permissions from "Sign in" down belong to the IAM principal that you sign in with.

## Reading the matrix

The two attach rows apply together. One of the two workspace actions is sufficient, but all three KMS actions on the key are needed alongside it.

`aws-external-anthropic:ListKeys` and `kms:ListKeys` are different actions with similar names. The first is part of viewing keys, and the second serves only the optional list.

## What the matrix doesn't cover

Three conditions sit with the organization rather than with a principal. CMEK must be turned on, the Compliance API must be on, and Anthropic must have given its approval for Access Transparency. A principal can hold every permission above and Anthropic can still decline to attach the key when the Compliance API or the approval is missing.